**Q: Our security team is reviewing the 30-day retention that comes with Claude's Mythos-class models. Are there extra controls we can add on our side, and where is the threat model written up?**

There are two optional additions for eligible organizations whose data is retained under Anthropic's covered-model policy: customer-managed encryption keys and access transparency audit logs. Both are limited to organizations that are eligible for them.

For the written analysis, go to the Anthropic Trust Center. A technical white paper there describes the threat model for retained data and the privacy controls associated with it. It also gives more information on Anthropic's documented information security program, which is risk-based and tested regularly.